A QA tester at a telecom provider has ten minutes to say whether a Zoom Contact Center integration is basically healthy before the developers dig deeper. He needs a short list of things to try.

The Zoom plugin's Contact Center runbook, in Anthropic's knowledge-work-plugins repository, offers four quick probes:

- The app context and status APIs return valid values.
- Engagement events fire when the agent switches engagements, that is, moves between customer conversations.
- Chat, video and scheduled callback can each be started and ended once without stale state.
- For web integrations, nothing is blocked by CSP (Content Security Policy) or a domain allow-list.

The tester runs them in turn and records which fail. A failed probe often matches an entry in the runbook's decision tree, which links symptoms such as missing engagement data or silent events to likely causes.